**Designing a table for Claude model details**

For a dashboard project, Amara needs a database table with one row per Claude model, and she has to decide on columns before loading any data.

Her columns can mirror the Claude API's List Models endpoint (`GET /v1/models`). It returns a `data` array of ModelInfo objects, one per model, with these fields:

- `type`, which is always `"model"`
- `id`, the unique model identifier
- `display_name`, a human-readable name
- `capabilities`, an object of support details that may be null
- `lifecycle`, the model's current stage
- `line`, the model line it belongs to
- `created_at`, `deprecated_at` and `retires_at`, which are datetime strings
- `max_input_tokens` and `max_tokens`, which are token limits

Amara makes `id` the primary key and shows `display_name` on screen. She allows nulls for `capabilities`, `line`, `deprecated_at`, `retires_at`, `max_input_tokens` and `max_tokens`, because each of those can be null.